`mount_path` and `file_id` are the two values in a file resource for Claude Managed Agents (beta): `file_id` says which uploaded file to use, and `mount_path` gives the path it is mounted at. Together with `type: "file"` they form one entry of `resources` in `client.beta.sessions.create`. This TypeScript call assumes that `agent`, `environment` and the uploaded `file` already exist.

```typescript
const session = await client.beta.sessions.create({
  agent: { type: "agent", id: agent.id, version: agent.version },
  environment_id: environment.id,
  async_tools: { type: "enabled" },
  resources: [{ type: "file", file_id: file.id, mount_path: "/data.csv" }],
});
```